Staging a campaign in a merchant agent built on anthropics/commerce-agents uses `stage_campaign` with `get_campaign_performance` and `get_listing`, the tools of `marketing-campaigns`. Price changes and promotions use `stage_price_update` and `stage_promotion` with `get_pricing_context`, which belong to `pricing-promotions`. Both flows display through `present_metrics` and `present_change_preview`. Listing edits use `stage_listing_update` with `search_listings` and `get_listing`, and display through `present_change_preview` alone; that flow is `catalog-listings`.